`GetClinicalNote` is the operation ID of the Zoom Healthcare API endpoint that lists clinical notes. Although the ID is singular, the summary attached to it reads "List clinical notes". The method and path are:

```
GET /clinical_notes/notes
```

The healthcare reference in the partner-built Zoom plugin for Claude, found in Anthropic's knowledge-work-plugins repository, records this operation under the `clinicalnotes` tag, with `https://api.zoom.us/v2` as the API's base URL.